HTTP 400 appears the moment a parking-rates chatbot swaps its model in staging. The tool list, containing `web_search_20260318`, was left untouched and worked an hour earlier.

If the replacement model does not support programmatic tool calling, this is the expected result on the Claude Messages API. From `web_search_20260209` onward, the web search tool defaults `allowed_callers` to `["code_execution_20260120"]`, meaning search is called from code execution so that results can be filtered (dynamic filtering). Models without programmatic tool calling require the direct setting, and when it is missing the API rejects the request with a 400 error whose message says to set it.

The corrected tool entry in Python:

```python
tools=[{
    "type": "web_search_20260318",
    "name": "web_search",
    "allowed_callers": ["direct"],
}]
```

Claude then calls web search directly and dynamic filtering does not run.